**The report for my pairwise Claude eval is broken. I left the win column empty for the reference version, since it can't beat itself. Related?**

Very likely. A primary metric that is missing on the reference variant breaks the eval report. In a pairwise eval, a judge compares each variant's output with the baseline's output, so it feels natural to leave the baseline's own rows blank. Fill them in instead, using the comparative metric's neutral value:

```
win = 0.5
```

Write that on every baseline row. The reference variant then has a value for the primary metric just as the other variants do, and the neutral number marks it as neither winning nor losing.